After a refused edit, a climbing gym network's developer isn't sure where Claude's booking-system secret now points. He had changed its hosts and paths to values that another stored secret already uses.

The refusal was `credential_already_exists` (`409`) from the Claude Tag API (beta, Claude Enterprise organizations only). The credential he was updating keeps its old hosts and paths.

He then reads the other credential in the Bundle, whose ID is in `error.details.credential_id`, because it might hold someone else's secret, which can't be restored. If his should replace it and both have the same type, he updates that existing credential with his secret and settings, using `null` for each unused optional field. The credential he originally tried to update can then be deleted.